**Q: We're setting up self-hosted Claude Managed Agents, and I noticed the web tools start out disabled. In what situations is it worth enabling them?**

Two situations call for the `web_search` and `web_fetch` tools. The first is when an agent's job involves researching a topic or reading current documentation, such as an agent that checks a library's latest reference pages before it writes code. The second is migration: if you're moving agents from the hosted Claude Managed Agents service to your own server and want them to keep their web access, turn the tools on, since a self-hosted server has both off by default. When search queries and URLs must stay under your control, use your own MCP server for web access instead.